"Which settings can I change for one run, and how do I say which agent I'm starting from?" asks a developer whose app drafts wedding-day schedules. One couple wants a much terser style than the agent's usual prompt gives.

In Claude Managed Agents (beta), the answer is the `agent_with_overrides` object passed as `agent` at session creation. It names the base agent with `id`. It may also carry a `version`; leaving that out selects the agent's latest version. Five fields can then be overridden, in any combination: `model`, `system`, `tools`, `mcp_servers` and `skills`. Each holds the value that this session should use. The terse run needs only `system`, shown here in Python:

```python
session = client.beta.sessions.create(
    agent={
        "type": "agent_with_overrides",
        "id": agent.id,
        "version": 1,
        "system": "Write wedding schedules as short timed lists.",
    },
    environment_id=environment.id,
)
```

On Amazon Bedrock, most such samples need changes.